Elena runs communications for her university's IT office and is drafting the welcome email that announces campus access to Claude. She has started writing her own question-and-answer sheet for new users and is finding it slow going.

An article for that audience already exists. Anthropic suggests that Claude for Education administrators share "FAQs on using Claude for Education at your university" from the Claude Help Center to help users get started successfully. It is written for students, faculty, and other account users, and it lives at support.claude.com/en/articles/11139144-faqs-on-using-claude-for-education-at-your-university.

Elena can put that link in the welcome email. Sharing it is in addition to setting up a documented university support channel for escalations, which Anthropic recommends doing before going live.